Two settings sit on a sticky note at a catering company, where a Ruby developer is adding monitoring to a menu-proposal tool built on the Claude API. One names the tracer provider and the other names the content mode. His first draft lists both side by side in a single flat hash.

That draft doesn't match the shape that the Anthropic Ruby SDK uses for OpenTelemetry tracing. In the `open_telemetry:` hash passed to `Anthropic::Client.new`, the two keys live at different depths. `tracer_provider:` is a top-level key. `content_mode:` goes one level down, inside a nested `traces:` hash.

```ruby
client = Anthropic::Client.new(
  open_telemetry: {
    tracer_provider: OpenTelemetry.tracer_provider,
    traces: {content_mode: :content}
  }
)
```

The fix is to move `content_mode: :content` under `traces:` and leave `tracer_provider:` where it was. Note that `:content` is written as a Ruby symbol.